**An unfamiliar label in a customer chat**

A print shop's chat assistant renders proofs, a job that takes several minutes. One customer asks about a short label in Claude's reply that matches no call ID in the developer's logs. The developer wonders whether to track it, or use it to check that results are authentic.

The assistant uses async tools on the Claude API, where a slow call gets a `status: "running"` result first and its outcome later. The API adds text to those results that gives each async call a short reference. That reference is for Claude alone. It differs from the call's `id`, and the application neither sends nor parses it; results are matched through `tool_use_id`.

Claude's responses or thinking can contain the reference, so anyone reading them, customers included, can see it. It is no proof that a result is real, so it shouldn't serve as an authenticity check.